**Q: I'm building a model picker for customers on Linked billing. What exact IDs can go in the allowlist?**

Linked billing, the Claude API beta in which customers pay for your product's Claude usage through their own Claude organizations, supports 20 models across five families:

| Family | Model IDs |
|---|---|
| Fable | `claude-fable-5-2`, `claude-fable-5-1`, `claude-fable-5` |
| Mythos | `claude-mythos-5-2`, `claude-mythos-5-1`, `claude-mythos-5`, `claude-mythos-preview` |
| Opus | `claude-opus-5-6`, `claude-opus-5-5`, `claude-opus-5`, `claude-opus-4-8`, `claude-opus-4-7`, `claude-opus-4-6`, `claude-opus-4-5-20251101` |
| Sonnet | `claude-sonnet-5-6`, `claude-sonnet-5-5`, `claude-sonnet-5`, `claude-sonnet-4-6` |
| Haiku | `claude-haiku-5-5`, `claude-haiku-4-5-20251001` |

Copy the IDs exactly. Two of them, `claude-opus-4-5-20251101` and `claude-haiku-4-5-20251001`, end in a date suffix.